**Need a Bundle off one Slack channel in Claude Tag. Terraform way?**

Destroy the `anthropic_beta_claude_tag_bundle_target` resource that links them. A Bundle target is what attaches a Bundle to a channel or workspace, and destroying the resource detaches the Bundle from whichever one it was attached to. The result is the same when the target is a Slack workspace instead of a channel.

If your goal is only to stop managing the link while the Bundle stays attached, don't destroy it: use a `removed` block, or run `terraform state rm` before deleting the block. These resources use the Claude Tag API, a beta available to Claude Enterprise organizations only.